Suppose a marketplace entry gets a new command or a new archive URL after Claude Code showed the old ones to a user for approval. The install or update is then refused, because the user's acceptance covers only the `headersHelper` command (the one that generates download headers) and the URL that appeared in the prompt. One allowance exists: a URL whose query string alone differs still passes. That allowance doesn't apply in the VS Code extension or when acceptance comes from the `--accept-command` flag.